Admin or Billing: a user needs one of these two roles in the customer's Claude organization to approve an OAuth app for Linked billing. Linked billing is the Claude Platform OAuth beta feature that lets customers pay for a product's Claude usage through their own organization. A person at the customer's company who has neither role can't approve the app on Claude's approval page.